**Seeing where centrally set policy came from**

Henrik, an IT administrator, rolls out Claude Code configuration to the whole company. He has been messaging engineers one by one to learn which policy their machines picked up. His company already collects OpenTelemetry (OTel) data from Claude Code, and he would prefer to find the answer there.

Claude Code 2.1.274 (September 17, 2026) added an OTel event for this, named `claude_code.managed_settings_resolved`. It reports the managed-settings sources and the state of the policy helper, so Henrik can query for it in place of asking around.

For more detail he sets an environment variable:

```bash
export OTEL_LOG_MANAGED_SETTINGS=1
```

With `OTEL_LOG_MANAGED_SETTINGS=1`, the event also carries the settings, in redacted form, along with digests. Machines need version 2.1.274 or later to emit the event.